**Where the titles and URLs of search results are**

A developer who wants to list the pages that Claude found with the Claude API's web search tool needs a title and a URL for each one. Every individual result supplies those two things, and its block type is `WebSearchResultBlock`. The block that contains the search results as a group has a longer name with "Tool" in the middle: `WebSearchToolResultBlock`.